**Code review: is `if response.diagnostics is not None` a sufficient check before logging the miss type?**

It covers only half of what can be missing. In the Anthropic Python SDK, a cache diagnostics result from the Claude API has two nullable levels. The outer `diagnostics` field is `None` on a first turn, when you didn't opt in, or when nothing diverged before the last breakpoint. The inner `cache_miss_reason` is `None` when the comparison with the previous request was still running as the response was serialized. Your check passes in that second case, leaving no `type` to read. Test both levels first:

```python
if (
    response.diagnostics is not None
    and response.diagnostics.cache_miss_reason is not None
):
    print(response.diagnostics.cache_miss_reason.type)
```